`blocking because Git Bash wasn't found` is an example of the error that appears on a Windows device without Git for Windows when a Claude Code `PreToolUse` or `PermissionRequest` hook was written for Bash. Such a hook can block every tool call it matches, including in Claude Desktop on 3P. Adding only `"shell": "powershell"` or `"onFailure": "continue"` doesn't fix it: tool calls can stay blocked, or go ahead without the hook's check. The real fixes are installing Git for Windows, writing the hook in exec form, or setting it up fully as a PowerShell hook.